`group_by[]` is an optional array query parameter of the legacy Claude API endpoint `GET /v1/organizations/cost_report`. It accepts any subset of two options, `"description"` and `"workspace_id"`. Once one or both are specified, the `results` list inside each daily time bucket may hold multiple cost items. This request groups by both options:

```bash
curl -G https://api.anthropic.com/v1/organizations/cost_report \
    -H 'anthropic-version: 2026-10-21' \
    -H "Authorization: Bearer $ANTHROPIC_API_KEY" \
    -d 'starting_at=2025-08-01T00:00:00Z' \
    -d 'group_by[]=description' \
    -d 'group_by[]=workspace_id'
```